Hannah administers a MongoDB database that sits in a private VPC. The support team wants an Anthropic-hosted agent to read ticket history from it. She doesn't want to hand over the password, allow arbitrary queries, or keep another server running.

For Claude Managed Agents, Anthropic's recommended pattern for any secret-bearing data source is the host-side custom tool. The application declares a custom tool; when the agent calls it, the session pauses with `requires_action`, the application's process runs the query, and it posts a `user.custom_tool_result` event through the Anthropic SDK's beta API (`client.beta.sessions.events` in Python).

Each of Hannah's objections is covered. The secret never enters the sandbox, and the database can stay in its private VPC. The agent is constrained to a fixed, audited set of queries, the ones the handlers implement. It is also the lightest path, with no standing server.